A Java handler that has received a Claude Managed Agents (beta) webhook should keep the body untouched, because verification needs the body as received and not a version that was parsed and serialized again. It also needs the headers as a `Map<String, List<String>>`. The Anthropic Java SDK wraps the map in `com.anthropic.core.http.Headers`, packs both values into `com.anthropic.core.UnwrapWebhookParams`, and verifies them with `client.beta().webhooks().unwrap(...)`.

```java
var headers = Headers.builder().putAll(requestHeaders).build();
var params = UnwrapWebhookParams.builder()
    .body(rawBody)
    .headers(headers)
    .build();
var webhookEvent = client.beta().webhooks().unwrap(params);
```